**Hardening Zoom's React samples for production**

Silent failures, direct DOM lookups and a client rebuilt on each render are three problems to fix when adapting Zoom's official React samples for the Meeting SDK for Web. Errors should be held in `useState`. The container should come from `useRef<HTMLDivElement>` in production instead of `getElementById`. The result of `createClient()` should live in `useRef`, since a call placed in the component body repeats with every render. This advice appears in the React gotchas table of the partner-built Zoom plugin's zoom-meeting-sdk-web skill.

```tsx
const [error, setError] = useState<string | null>(null);
const containerRef = useRef<HTMLDivElement>(null);
const clientRef = useRef<ZoomClient | null>(null);

useEffect(() => {
  if (!clientRef.current) {
    clientRef.current = ZoomMtgEmbedded.createClient();
  }
}, []);
```